**I've been using Claude Pro with my work email for a year. My company just bought a Claude plan. Can I bring my stuff over?**

Possibly, and much of it, but not all of it. When a personal Claude account (Free, Pro, Max, or Ultra) uses the same email address you use with your organization, you may be able to move a large share of your work into the organization's Team or Enterprise workspace. Two routes exist. One is a voluntary migration, which you start yourself and which is supported on both Team and Enterprise plans. The other is started by an admin, who claims accounts on the organization's domain; only Enterprise plans have that route. Some content can't move by either route.